**Is threshold compaction free?**

*Q: Since the Claude API does the summarizing on the server, I figured it's housekeeping that doesn't cost me tokens. Right?*

No. Threshold compaction (beta, enabled with the `compact_20260112` edit and the `compact-2026-01-12` header) needs an additional sampling step to write the summary. That step counts toward both your rate limits and your bill.

You can see it in `usage.iterations`, an array that reports usage per sampling iteration. When compaction occurs, a `compaction` iteration comes first and the main `message` iteration follows, each with its own token counts:

```json
"iterations": [
  { "type": "compaction", "input_tokens": 180000, "output_tokens": 3500 },
  { "type": "message", "input_tokens": 23000, "output_tokens": 1000 }
]
```

Here the summary step read 180,000 input tokens and produced 3,500 output tokens before the reply was generated.